**When selected text stays out of a Claude Code message in VS Code**

Text you select in VS Code goes into your Claude Code chat panel message by default, with two exceptions where the extension adds no more than the file's path. One is a file inside the workspace that matches `files.exclude` or `search.exclude`. The other is a file git ignores, provided VS Code's `search.useIgnoreFiles` and the extension's `respectGitIgnore` both remain on, as they are by default. Running the Claude Code CLI in the integrated terminal is outside this filter, so selections in those files can reach Claude there.